Nadia is deciding what inputs her studio's saved agenda request should ask for. Her draft expects entries like "design review" and "March 1", and a coworker testing it in Claude Code loses the second word of an unquoted value without any warning.

The request is an MCP prompt, a saved message offered by an MCP server. Claude Code splits what people type after a prompt at each space, so values with spaces need quotes. Choosing arguments whose values have no spaces means nobody has to type quotes. A date can be written as `2027-03-01`, and a value that needs several words can be joined with hyphens, such as `design-review`. With the MCP Python SDK, she states both formats in the docstring:

```python
@mcp.prompt()
def draft_agenda(meeting: str, day: str) -> str:
    """Draft an agenda. Give the meeting like design-review and the day like 2027-03-01."""
    return f"Draft an agenda for the {meeting} meeting on {day}."
```